A help-desk product has a "Investigate this bug" button. The developer has already defined a Claude agent and an environment for it to run in. Now each click should start a fresh run with a readable label, and the ticket record needs a handle for that run.

In Claude Managed Agents (beta), a run is a session. The PHP SDK (1.0.0 or later) starts one by referencing the existing agent and environment:

```php
$session = $client->beta->sessions->create(
    agent: ['type' => 'agent', 'id' => $agent->id, 'version' => $agent->version],
    environmentID: $environment->id,
    asyncTools: ['type' => 'enabled'],
    title: 'Quickstart session',
);
echo "Session ID: {$session->id}\n";
```

The `agent` array names both the agent's ID and its version. The environment argument is spelled `environmentID`, with a capital `ID`. The developer replaces the `title` with the ticket subject and saves `$session->id` on the ticket, since later calls that send messages or stream events take that ID.